Organization settings is where an Owner restores what turned off after a Claude Enterprise organization moved from the Claude Code and Cowork (local mode) HIPAA configuration to the unified HIPAA configuration. Network egress is under Capabilities > Code execution. The built-in GitHub integration is under Connectors. "Always allow" for connector tools that make changes is under Capabilities > Tool approvals. Other connectors come back one at a time in Connectors: accept the terms, then set tool permissions again. Review your own network policy before restoring network egress or GitHub, since both can open an outbound path from cloud sessions.